**Q: I sent a `fallback_credit_token` with Claude beta Messages API requests. Where do I see what happened to it, and why do my batch results show nothing?**

Look at the `fallback_credit` field of the `BetaUsage` object. It holds a `BetaFallbackCreditUsage` object, or null, giving the outcome of the `fallback_credit_token` presented on that request.

The field is present on every response to a non-batch request that carried the token, in either redemption mode. It is absent otherwise. Your batch results are behaving as documented: batch items accept the token, ignore it, and carry no outcome object. Only a non-batch request that included a `fallback_credit_token` returns this outcome.